**A colleague told me the IPGeolocation.io MCP Server has time zone tools but nothing for astronomy or user-agent strings. True?**

Only the first half is correct. The IPGeolocation.io MCP Server does handle timezone lookups and conversions, through `get_timezone` and `convert_timezone`. It also offers two tools for astronomy data, `get_astronomy` and `get_astronomy_time_series`, and two for user-agent parsing, `parse_user_agent` and `bulk_parse_user_agent`. That makes six tools across the three areas, two for each, out of the 16 that ipgeolocation.io's official server provides. Bulk operations in this server default to a cap of 1,000 items per request.